**A leftover token after an install behind full inspection**

The tooling team at a news publisher has finished installing an MCP tunnel so that Claude Enterprise can search an archive MCP server. Their outbound gateway decrypts every connection with no exceptions. A cleanup checklist shows that the token used during installation is still active, and someone suggests keeping it in case it is handy later.

It should be revoked. A forward proxy that intercepts TLS can read the tunnel's setup token. When it inspects all connections, it can also read the connect token and the tunnel hostnames. Anyone who holds both the setup token and the connect token can impersonate the tunnel stack's own proxy, `mcp-proxy`.

With the publisher's gateway inspecting everything, both tokens pass through it in readable form. The fix is to revoke the setup token once setup is done.